**GitHub guardrails in the Sentry autofix quickstart**

In Anthropic's Sentry autofix quickstart, a Claude Managed Agents session fixes a production error in a clone of a repository and pushes a branch, and a host server opens the pull request. The agent reads error text that outsiders can write, and several checks stand between its work and the base branch.

The first runs at startup. Unless an active GitHub ruleset requires a pull request for `GITHUB_BASE_BRANCH`, the server exits with "is not protected" or "classic branch protection rule but no ruleset". Only enforcement set to Active counts; Evaluate mode and classic rules do not. A push to the base branch that gets rejected is that protection doing its job. The `open_pull_request` error "No commits between" signals a push that failed or went to some other branch.

The second check inspects commit messages. The tool returns an error that a commit "would close or resolve an issue" when fix, close or resolve is followed by an issue reference, or by a hyphenated word Sentry would take for a short ID (`Fix off-by-one` is an example). Since the prompt steers the agent toward other verbs, such a message is either a slip or an injection. The agent rebuilds the commits on a fresh branch, and a recurring error means the Sentry event should be read for injected text.

The third is an end-of-session recheck that fails closed: the host closes the pull request with an explanatory comment. One trigger is later commits that no longer pass inspection, possible only if revoking push access failed, which is logged as "could not revoke push access". The other is GitHub being unreadable three times in a row.

Merging does not resolve the Sentry issue. According to the quickstart, that happens on the next release that contains the commit, or by hand.